**Now that structured outputs exists, is there any reason left to control Claude's format with prompts?**

Yes: flexibility. Structured outputs is the Claude Platform feature to use when you want JSON that follows a schema. When you need more flexibility than a schema allows, prompting techniques for consistency are the better choice.

Those techniques include defining the format precisely with JSON, XML or a custom template, supplying examples of the output you want, and grounding answers in retrieval. Prefilling, where you write the start of the `Assistant` turn, is also among them, though it is unsupported on Claude 4.6 and later models and on Claude Mythos Preview. To decide, ask whether a schema captures everything you need. If it does, choose structured outputs; if it is too restrictive, shape the response through the prompt.